An external reviewer asks a finance manager for every market-value adjustment made to one token, at what price, and how each wallet's cost changed. In TRES Finance these adjustments are called reevaluations, and the tres-cost-basis skill in the TRES Finance plugin for Claude Code lists them with the `reevaluation` query. It passes `limit` and `offset`, narrows to chosen assets with `assetClassId_In`, and sets `ordering: "-timestamp"`. Each result gives `unitPrice`, `currency`, `isImpairment` and the asset class, while `appliedCostBasis` holds `totalCost`, `revaluedCostAdjustment` and the `internalAccount`.

```graphql
query GetReevaluations($limit: Int, $offset: Int, $assetClassId_In: [ID]) {
  reevaluation(
    limit: $limit,
    offset: $offset,
    assetClassId_In: $assetClassId_In,
    ordering: "-timestamp"
  ) {
    totalCount
    results {
      id
      timestamp
      unitPrice
      currency
      isImpairment
      assetClass {
        id
        symbol
      }
      appliedCostBasis {
        id
        totalCost
        revaluedCostAdjustment
        internalAccount {
          id
          name
        }
      }
    }
  }
}
```